Standing beside a broken bike, a rider describes a skipping chain to a repair app built on the Claude API and sees an empty reply bubble for several seconds. The developer suspects a bug, because she already streams every response.

No bug is needed to explain it. When the model thinks before it answers, a streamed response can open with seconds of nothing. What streams during that phase is decided by the `display` field on the thinking configuration: nothing readable, a readable summary of the thinking, or the short progress notes that some models write between tool calls. For this chat screen the summary is the candidate, although on some models it arrives only when thinking ends and fills none of the wait. Accepted values, supported models and defaults are listed in Claude Platform's thinking documentation, which she should read before changing the field.